**Does turning on streaming affect which model we can choose for a Claude-powered support chat, or are those unrelated decisions?**

The two can be linked. In some cases, streaming makes it possible to use more advanced models that have higher base latencies. The reason is progressive display: customers see the answer arrive piece by piece, which mitigates the impact of longer processing times.

The words "in some cases" matter here, since this is a possibility and carries no guarantee for every chatbot. To benefit, use the Anthropic Streaming API and have your front end show each chunk of text as it arrives.